The stakeholder-update skill in Anthropic's product-management plugin gives advice on the language of updates for customers and other external readers. Three things are to be left out: internal jargon, ticket numbers and technical implementation details. The skill also sets a rule for framing, which it words as "Frame everything in terms of what the customer can now DO, not what you built."